**Asking a standalone research question without writing display or reset code**

A developer with a question that needs no earlier conversation can skip writing progress output, context clearing and result rendering by hand. All three jobs are handled internally by the packaged Python research module from "The one-liner research agent", a Claude Cookbook recipe for the Claude Agent SDK dated September 12, 2025. The function to import from `research_agent.agent` is `send_query`, and it is called with `await`:

```python
from research_agent.agent import send_query

result = await send_query("What is the Claude Code SDK? Only do one websearch and be concise")
```